Anyone wanting to see every app that can be linked to Claude can find the complete list at claude.ai/directory/connectors. When Anthropic announced its everyday-life expansion on April 23, 2026, it said the feature was offered across all plans, while use on mobile was in beta. The feature in question is connectors, Anthropic's name for the links between the Claude apps and outside services.